# Troubleshooting a renovation spreadsheet made with Claude

**The preview shows no colors, fonts, or formulas.**
The chat preview of an Excel file that Claude creates covers basic table structure. Color-coded cells, typography, formatting, and working formulas may not show up there. Download the spreadsheet and open it first; request revisions only after seeing the complete sheet.

**The downloaded file works but looks plain.**
Look at the wording of your request. A bare instruction like "Create a spreadsheet" might lead Claude to basic formatting. Claude can produce higher design quality, but it needs to be told explicitly that appearance matters as well as function. Name the elements you want, such as custom typography, a particular color palette, color-coded priorities, clean section headers, and tight visual hierarchy.

**A delivery slipped and the schedule is unclear.**
Claude can use the renovation spreadsheet to lay out the installation sequence. Ask which step comes first, which steps can't begin until another is finished, and where contractors typically end up waiting on each other. Then describe the problem directly, for example: "If my cabinet delivery is delayed by three weeks, what does that do to the timeline?"

**Every new question means explaining the whole renovation again.**
Set up a Project in Claude, which keeps decisions, quotes, and progress organized as the work unfolds. Put the style guide, the material choices, and the budget decisions into the project's files. Weeks later you can ask about the renovation without repeating that background.